A data pipeline repair agent trims old reasoning from its history to keep long sessions manageable. Since that change, the stronger model it consults has stopped reusing its cached transcript, although the guidance seems as good as before.

Two features are interacting here. The advisor tool (beta) on the Messages API can cache the advisor model's transcript when `caching` is set on the tool definition, and that cache relies on a stable prefix. Context editing's `clear_thinking`, when given a `keep` value other than `"all"`, shifts the advisor's quoted transcript each turn. The result is advisor-side cache misses.

The effect is on cost only, and advice quality is unaffected. To preserve advisor cache stability, set `keep: "all"` in the `clear_thinking` configuration. The team can then check that `cache_read_input_tokens` is non-zero on the second and later `advisor_message` entries in `usage.iterations`.